**Q: I've always assumed a `tools/call` result in MCP is the finished tool output. Is that still safe, and what about older servers?**

It is no longer safe under SEP-2322, the Model Context Protocol proposal for Multi Round-Trip Requests (created 2026-02-03). That design makes the response to methods like `tools/call` polymorphic: it may be final content, or it may be a request for more input. To tell them apart, `Result` gains a `resultType` field, which your client should parse to learn what kind of result it holds.

```typescript
export interface Result {
  _meta?: MetaObject;
  resultType: ResultType;
  [key: string]: unknown;
}
```

When the field is missing, the client should assume `"complete"` for backwards compatibility. The SEP is Final and frozen, so consult the current MCP specification for later changes.